After letting a model label his cells from an existing atlas, an immunology graduate student sees that a large share of them came back with weak scores. He wonders whether something broke.

In `label_transfer.md`, the scANVI label transfer reference of the scvi-tools skill in Anthropic's bio-research plugin, many low-confidence predictions are attributed to novel cell types in the query, meaning the new, unannotated dataset. The recommended solution is to annotate the low-confidence cells manually.

To find those cells, he can use the file's confidence filter on `prediction_score`, the maximum of each cell's soft predictions:

```python
soft = scanvi_query.predict(soft=True)
adata_query.obs["prediction_score"] = soft.max(axis=1)

confidence_threshold = 0.7
low_conf = adata_query[adata_query.obs['prediction_score'] < confidence_threshold].copy()
```

The cells in `low_conf` are the ones he labels by hand, since they may be types new to the annotated reference.